To see another participant's video in a Zoom Video SDK session on Linux, an app subscribes to that participant's VideoPipe. Calling the video helper does not do this job, since the following call turns on the local user's camera:

```cpp
videoHelper->startVideo()
```

The partner-built Zoom plugin's `video-sdk/linux` skill, kept in anthropics/knowledge-work-plugins, records this among its key learnings under the heading "Helpers Control YOUR Streams Only".